Lot descriptions at a small auction house are drafted by Claude from a PHP back office. The key in use isn't scoped to one workspace, and the developer wants the workspace filled in automatically without trampling any request that already names one.

A middleware in the Claude API PHP SDK does this. It is a function that receives each request plus a `$next` callable, and it is registered through `requestOptions:`:

```php
use Anthropic\Client;
use Psr\Http\Message\RequestInterface;
use Psr\Http\Message\ResponseInterface;

$workspaceMiddleware = function (RequestInterface $request, callable $next): ResponseInterface {
    if (!$request->hasHeader('anthropic-workspace-id')) {
        $request = $request->withHeader('anthropic-workspace-id', 'wrkspc_...');
    }

    return $next($request);
};

$client = new Client(requestOptions: ['middleware' => [$workspaceMiddleware]]);
```

The `hasHeader()` check means the `anthropic-workspace-id` header is added only when the request lacks one. A `workspaceID:` passed on an individual call still wins, and the middleware's header also reaches the tool runner and the Managed Agents methods.